A game studio generates quest dialogue with Claude in large overnight runs at half the standard price. The team now wants those runs to use a feature that is still in beta, and the Go developer is hunting for where to switch it on in code built around `client.Messages.Batches`.

The overnight runs are Message Batches: Messages API requests processed asynchronously at 50% of standard prices. In the Claude Go SDK, a batch that needs a beta feature goes through a different service, `client.Beta.Messages.Batches`.

The types change along with the service, because each batch type has a `Beta` twin. `MessageBatchNewParams` becomes `BetaMessageBatchNewParams`, which carries the `Betas` field that names the beta features. `MessageBatchGetParams` becomes `BetaMessageBatchGetParams`, and `MessageBatchSucceededResult` becomes `BetaMessageBatchSucceededResult`. The studio's update therefore touches the code that creates, polls and reads the batch.